**Q: Creating a Claude Managed Agents session failed with a 400 and the message `allowed_domains.0: IP addresses are not supported...`. What does the `.0` mean, and why did this surface at session creation?**

The message names the offending list and the zero-based index of the bad entry, so `allowed_domains.0` is the first item in a web tool's `allowed_domains`. Domain lists for `web_search` and `web_fetch` that break the rules are rejected with a 400 `invalid_request_error` on agent create and update, and also on any session create or update that supplies `tools`, which is the case you hit. IP addresses are rejected in any form. Replace the entry with a plain hostname such as `example.com`, without a scheme, port or wildcard.